A small manufacturer runs a Rust command-line tool on the shop's server. Each night a PDF of production figures lands in a folder, and the tool's author wants to hand that file to Claude. His first draft reads the bytes by hand into a buffer, though the file is already on disk.

The Files API in the Anthropic Rust SDK takes an `anthropic::Upload`, a value describing the file to be sent. For a file on disk, `Upload::from_path` builds it. That function is async, so it is awaited, and `content_type()` is then chained on to set the MIME type.

```rust
use anthropic::Upload;

let upload = Upload::from_path("report.pdf").await?.content_type("application/pdf");
let file = client.files().upload(upload).await?;
```

Note the order in the first line: `.await?` comes before `.content_type("application/pdf")`. The second line sends the prepared file, and no beta header is needed.